**Q: My plan is to register one app in Zoom Marketplace and use it for both testing and real users. That's the normal approach, isn't it?**

Not according to the testing guide in the Zoom plugin for Claude, from Anthropic's knowledge-work-plugins repository. Its advice is to always create separate apps for development and production. The development app is for testing and debugging, and it has its own development Client ID and Secret. The production app serves live users and has a different, production Client ID and Secret.

In practice, you go to Zoom Marketplace (https://marketplace.zoom.us/) and create two apps. The guide's example names are "MyApp - Development" for testing and "MyApp - Production" for live deployment. Environment variables then decide which set of credentials your code uses.